How would a parking-payments startup find out if an Access Transparency event from last spring quietly disappeared from its Activity Feed? Its lead engineer assumed the scheduled check covered that.

The scheduled check covers less. `axt-verify run`, Anthropic's verifier command for the beta transparency log, re-reads only the last 7 days of events, so it re-checks recently served events and not the whole history. The startup therefore needs to keep the events it exports.

With those copies in hand, `axt-verify events FILE` can prove at any later date that they are still committed in the log, although it does not re-read the feed. Detecting an older event that was removed from or rewritten on the feed takes a separate step: re-export that date range from the Activity Feed and compare it with the kept copies. The fresh re-export can itself be verified with `axt-verify events FILE`.